Is it allowed to send only the encrypted Sealed Safety Data to your own bucket and leave Transcripts and Safety Cases out of it? With the Enterprise Frontier Safeguards (EFS) beta, the answer depends on the platform. Claude Platform on AWS and Claude Models on Google Cloud (Anthropic managed) require your bucket for those items too. The platform where customer-owned storage is mandatory for Sealed Safety Data but optional for Transcripts and Safety Cases is Claude Platform.